With two weeks before a trade show, Ravi has to get a remote presenter's picture into a panel of his company's Windows demo app, and he has no wish to write drawing code for video frames.

`IZoomVideoSDKCanvas` in the Zoom Video SDK for Windows lets the SDK render video directly to the application's HWND, its window handle. The Windows API reference in the Zoom plugin for Claude marks this approach "Recommended for most apps." A participant's canvas comes from `GetVideoCanvas()`. Rendering starts with `subscribeWithView(hwnd, aspect, resolution)` and stops with `unSubscribeWithView(hwnd)`. To change the aspect ratio there is `setAspectMode(aspect)`, and `setResolution(resolution)` changes the resolution. All four return `ZoomVideoSDKErrors`.

```cpp
IZoomVideoSDKCanvas* canvas = user->GetVideoCanvas();
canvas->subscribeWithView(hwnd, aspect, resolution);
canvas->setAspectMode(aspect);
canvas->setResolution(resolution);
canvas->unSubscribeWithView(hwnd);
```

Ravi passes his panel's handle when the presenter should appear and passes it again to stop rendering.